An operations director is skeptical that companies run AI agents in large numbers outside of pilots. He asks his analyst for a published figure from a vendor whose tools his teams already use.

The analyst points to Anthropic's case study on Atlassian, the maker of Jira and Confluence. It reports that more than 5 million AI agents ran in Atlassian customers' business workflows in a single month. The case study says the figure keeps climbing as customers drop agents into more loops across their workflows. The analyst adds a qualification: the study does not say that Claude ran all 5 million. Its statement is that Claude drives the most complex of those experiences, while Gemini Flash is Atlassian's default model for general-purpose customer agents.